A streaming tool runner in the Claude SDKs gives your code a stream object on every iteration, and you iterate that object to read events. Each turn's response can then be processed incrementally, without waiting until the turn is complete. The tool runner is the SDK helper that runs tools when Claude calls them and manages conversation state; it is in beta on every model. Streaming has two exceptions: the PHP tool runner does not currently offer it, and the Rust SDK has no tool runner.